**Q: Omni's Code with Claude talk: who gave it, and what did it cover?**

The speaker was Chris Merrick, Omni's cofounder and CTO. His Code with Claude session dealt with the agentic harness for analytics that Omni built around Claude models, and it covered three topics. Merrick showed how Omni architects its multi-agent system, meaning a setup in which several agents are involved rather than one. He also went through how the company designs and sizes the tools its agents use. The third subject was evaluation: how Omni judges the effectiveness of what it has built. A recording of Merrick's session is offered on its Code with Claude page.